`tool_removal` is the block to use when a Claude Messages API application wants a tool gone between turns. It sits in the `content` of an appended `role: "system"` message and withdraws the tool while the `tools` array stays untouched. Deleting the tool from `tools` would be costly: that array comes first in the cached prefix, so editing it invalidates the prompt cache for the entire conversation. The block belongs to mid-conversation tool changes, a beta on supported models such as `claude-opus-5-6`, and the request must send `inline-tools-2026-09-15` or `mid-conversation-tool-changes-2026-07-01` as a beta header, depending on the platform.